**On-call runbook: fallback credit retries are failing**

Use this runbook when the Claude API rejects retries that carry a `fallback_credit_token`. That token comes from a refusal and belongs to fallback credit (beta header `fallback-credit-2026-07-01`), which spares a retry on another model from a second charge for caching the conversation.

1. **Check the status code.** A 529 `overloaded_error` with `fallback_credit_token: redemption temporarily unavailable` means the token can't be verified at the moment. Nothing in the request needs editing. Resend it with the same token inside the 5-minute window, and remember that the SDK already retries this status.

2. **For a mismatch error, compare the two requests.** Log the body and the `anthropic-beta` header of the refused request and of the retry. The match disregards key order and whitespace, so compare parsed JSON and not raw text. In Python:

```python
import json

def differing_fields(refused_raw, retry_raw):
    a, b = json.loads(refused_raw), json.loads(retry_raw)
    return sorted(k for k in a.keys() | b.keys() if a.get(k) != b.get(k))
```

   The helper lists the top-level fields that differ, including ones that a retry changes on purpose, such as the model and the token. Compare the two header values as well, since a beta on only one request can produce the same message as a body difference.

3. **Ask the API for the reason.** In a test, send the token with `mode: "best_effort"` and look at `reason` in the response. This test is billed.

4. **Escalate.** Give support two request IDs: the refusal's and the retry's.